An architecture-firm proposal writer is expanding fast, and a developer adds a fresh AWS account for overflow traffic to Claude on Amazon Bedrock. Sales also uploads a spreadsheet of customer IDs supplied by a reseller. Test calls succeed, so both changes look ready to ship.

Those IDs are meant to be user profile IDs, which attribute each request to an end customer. On Amazon Bedrock and Claude Models on Google Cloud (Google managed), a successful response doesn't confirm that an ID matches one of your profiles, so two rules apply. Send only the IDs of user profiles you created, and send them only from accounts and projects you linked.

The developer should replace the reseller's values with IDs of profiles the firm created. The new AWS account must be linked to the organization that creates those profiles, and the Anthropic account team told which account was linked.